After an app update, turns began failing for a team of game developers, and their gateway's logs showed requests refused with 401 and 404 responses. The studio used Claude Desktop in a third-party deployment on a Gateway connection.

Claude Desktop v6.28899.2 (2026-11-19) changed the requests that Auto mode sends on Gateway connections. Auto mode is the mode in which a safety check decides on actions, and its requests now carried session details such as rules, folder paths, a user name and Git state. If the gateway refused them with a 401 or 404, the turn failed.

Setting `inferenceGatewayAutoModeServerChecks` to `false` avoided the failures, but only until Claude Code drops its built-in check. Where a Claude apps gateway serves the settings, that key must stay out of `gateway.yaml`, because adding it stops the gateway from starting.